Two to four weeks is the benchmark for producing video content (script, production, editing), and the same 2-4 weeks applies to an ebook or whitepaper (outline, draft, design, review). A landing page is measured in business days instead: 5-7 of them, for copy, design, development and QA. All three estimates appear among the production timeline benchmarks of the campaign-plan skill, part of the marketing plugin that Anthropic keeps in anthropics/knowledge-work-plugins.